**Blocking when no tests were run**

To block at the Stop event because no tests were counted, a Claude Code hook script does two things: it writes a decision of "block" with the reason "No tests were run" to stderr, and it exits with code 2.

```bash
echo '{"decision": "block", "reason": "No tests were run"}' >&2
exit 2
```

These lines execute only if the tracked test count equals 0. They form the last step, the Stop hook, of the cross-event workflow shown in "Advanced Hook Use Cases", a reference in the plugin-dev toolkit's hook-development skill.